**Planning database columns for Claude Managed Agents events**

A team that copies Claude Managed Agents session events into its own database often begins with three columns: `id`, `type` and `processed_at`. That records that something changed and drops the detail that certain events bring with them. Three event types deserve extra columns.

| Event | Extra field | What it tells you |
| --- | --- | --- |
| `session.status_idle` | `stop_reason` | Why the session stopped and what kind of action the user must take next |
| `span.model_request_end` | `model_usage` | Token counts for cost tracking and efficiency analysis |
| `agent.thread_context_compacted` | `pre_compaction_tokens` | How much was squeezed when history was summarized |

**Model requests.** Give `span.model_request_end` its own table. Four integer columns hold the contents of `model_usage`: `input_tokens`, `output_tokens`, `cache_read_input_tokens` and `cache_creation_input_tokens`. Keep the two cache counts apart from plain input so that efficiency queries can compare them. If you later attach prices, look them up per model, because the price of a cache read differs from one model to another.

Two more columns complete the row. `is_error` is a boolean. `model_request_start_id` is an event ID such as `"sevt_123"`, distinct from the event's own `id` such as `"sevt_456"`, so type it as an event identifier and avoid confusing it with the primary key.

**Compactions.** The `agent.thread_context_compacted` event fires when the conversation history has been summarized so that it fits in context. One column for `pre_compaction_tokens`, next to `processed_at`, is enough to list when each compaction happened and how large the squeeze was.

**Idle events.** `stop_reason` is an object with a `type`, so give that value a column of its own for filtering, for instance on `requires_action`.